**Which Claude Code versions added the session and prompt hooks**

For new session initialization, Claude Code 1.0.62 added a hook named SessionStart. Its counterpart by name, SessionEnd, appeared later, in version 1.0.85. Going back further, version 1.0.54 made two hook changes at once: the inputs passed to hooks gained the current working directory, and Claude Code gained the hook event called UserPromptSubmit.